Two message types, msg_type 15 and msg_type 16, distinguish regular video from screen sharing in Zoom RTMS. The first belongs to video. The second belongs to screen share, which RTMS treats as a different media type with a different event, so a handler for `video` is not the place to capture a shared screen. The partner-built Zoom plugin for Claude documents the dedicated event under the name `sharescreen`.